# Symptom: a page spawned a tab and Claude was never told

**Setting:** an application executes calls for Claude's browser use tool (`browser_toolset_20260801`). A click made the page open a second tab, yet the text Claude received says nothing about it, leaving `list_tabs` as Claude's only way to find it.

**Cause 1: the click's result had no block.** On members other than `new_tab`, `switch_tab`, `close_tab` and `list_tabs`, the `browser_state` block is optional, so executors can overlook it. A changed set of tabs is a reason to send it, as are a new active tab, a new title or URL, or any `state_changes`. List every open tab and mark the one your executor left active. In the `tool_result` (with `"toolset_name": "browser"`), `content` becomes:

```json
[
  { "type": "text", "text": "Clicked element ref_5." },
  {
    "type": "browser_state",
    "tabs": [
      { "tab_id": "tab-1", "title": "Documentation", "url": "https://example.com/docs", "active": true },
      { "tab_id": "tab-2", "title": "Pricing", "url": "https://example.com/pricing" }
    ],
    "state_changes": [{ "type": "tab_opened", "tab_id": "tab-2" }]
  }
]
```

The API then appends its `Tab Context` footer, a text listing of the tabs, to the acknowledgment.

**Cause 2: the click failed.** A result with `is_error: true` can't include `browser_state`. Such a tab never gets a `tab_opened` entry; add it to `tabs` on the next successful result. Download events from a failed call are likewise postponed to the next success.

**Cause 3: the block rode on a result that renders no footer.** That applies to every `zoom` result, to results without a `text` block (unless the block reports a download event), and to an empty `tabs` list on a call that passed no `tab_id`.